A recruiter's engineering team wants candidates to test their camera before an interview. The developer assigned to it has a canvas ready and asks how to point the camera test at it.

The Diagnostic Page Pattern example for the Zoom Probe SDK, included in the Zoom plugin's probe-sdk skill in Anthropic's knowledge-work-plugins repository, uses `diagnoseVideo` on a `Prober` instance. The first argument names the camera by its device ID. The second sets `rendererType` to 2 and passes `videoCanvas`, the parameter given to the example's `runDeviceChecks` function, as the `target`.

```javascript
const videoResult = await prober.diagnoseVideo(
  { video: { deviceId: cameraId } },
  { rendererType: 2, target: videoCanvas }
);
```

The example's notes add a warning: "`rendererType` target requirements must match chosen renderer." A developer who picks a different renderer has to supply a target that meets that renderer's requirements.